`model_context_window_exceeded` is a stop reason that Messages API code should handle when it migrates from Claude Opus 4.1 to Claude Opus 5.6. A second step is also specific to Claude Opus 4.1 as the starting model. If your requests use an earlier version of the text editor tool, update that tool as part of the migration.